**Q: Summaries tend to flatten things. Am I right that Anthropic's enterprise-search plugin explicitly tells Claude to keep the caveats in?**

You are. The plugin's knowledge-synthesis skill, which lives in the knowledge-work-plugins repository and turns multi-tool search results into one answer, lists "Preserve important nuance and caveats" among its summarization rules. Two neighboring rules concern how much the user gets to see. Claude is told to include enough detail that the user can decide whether to dig deeper, and always to offer more detail if the result set was large. The skill's large tier is 15+ results, and its template for that tier ends with the question "Want me to dig deeper into any specific aspect?"